Port 8080 and the path `/` are the defaults for the webhook server in the SDK for Zoom Realtime Media Streams (RTMS), the service that delivers live Zoom media to a backend. A developer who wants a different port sets `ZM_RTMS_PORT`; one who wants a different path, such as `/webhook`, sets `ZM_RTMS_PATH`. Neither environment variable has to be set, as the Zoom plugin's `zoom-rtms` skill in anthropics/knowledge-work-plugins marks both optional.

```bash
ZM_RTMS_PATH=/webhook
```